Six branch libraries are merging their catalogues, and the agent doing the merge has been busy for half an hour. The developer's staff portal offers a progress spinner and nothing else, so librarians can't ask a question or call the job off.

Claude Managed Agents (beta, header `managed-agents-2026-04-01`) lets a client steer a session with async tools while the agent's scripts and tool calls are still open. The portal can send the agent a `user.message` or ask it for a report. It can end work early, for example with a `user.interrupt` event, which ends the open scripts of the threads that it reaches. It can also reconnect and find the calls that still wait on it. All of this needs two things in place: a session, and a client that answers the session's tool calls.